A maintainer has ported a parser to a new language and deliberately kept a few of the original's defects so the two versions match. Now the tests pass, and he has two questions: how does he know the final stage is finished, and when do those preserved defects get fixed?

In Anthropic's Claude Code Migration Kit, such defects carry BUG(port) markers: the rule is to reproduce the behavior bug-for-bug, mark it, and fix it only after parity with the original. The kit's run notes report that Run 2, the C → Rust port on 2026-06-11, revealed two gaps here. Step 6, the last of the kit's six steps, had no defined done-gate, and BUG(port) markers had no post-parity process.

Both were fixed. The kit defined a done-gate for Step 6 and added `prompts/06-post-parity.md` for the work that follows parity.